The cloud team at a car-rental chain runs on AWS and is making an encryption key for its fleet-maintenance assistant, supplied by a vendor on Claude Platform. Out of habit, an engineer starts narrowing the key to particular workspaces.

For a customer-held key under Enterprise Frontier Safeguards (EFS), the team follows Anthropic's AWS KMS guide for customer-managed keys with two changes. The key is not limited to specific workspaces, and the key policy's `StringEquals` block is replaced with this one:

```json
"StringEquals": {
  "kms:EncryptionContext:anthropic:org_uuid": ["<ORGANIZATION_UUID>"],
  "kms:EncryptionContext:anthropic:user_profile_id": ["<USER_PROFILE_ID>"]
}
```

The vendor fills in both placeholders beforehand: the UUID of its organization that carries customer traffic, without `org_`, and the chain's user profile ID. Once the new key exists, the chain sends its ARN back to the vendor, which registers it with Anthropic.